**Q: If the Claude API drops one of the thinking blocks I send back, how much of my prompt cache do I lose, and is there a trick to avoid it?**

You lose the messages cache from that block's position onward. The tools cache and system cache are untouched. A drop can happen, for example, when a block is replayed to a model that can't read it, or when a history-editing check results in `drop_block`. Any block the API drops on a request has this effect.

No workaround preserves the cache once a block is dropped, unlike tool or system prompt changes, which have cache-safe forms on supported models. The cache does stay intact for thinking blocks that the receiving model can read and that you pass back unchanged.